**How does the Anthropic TypeScript SDK decide whether and when to retry?**

*I'm tracing traffic from `@anthropic-ai/sdk` and want to understand the retry rules. Is the status code the only input? And is the delay fixed?*

No on both counts. The status code can be overridden by a response header named `x-should-retry`, whose value is `true` or `false`. When that header is present, the SDK obeys it in place of the status. A 5xx response, normally retried, is therefore left alone if it carries `x-should-retry: false`.

The pause between attempts depends on another header, `retry-after`. The SDK waits for as long as that header specifies. Otherwise it uses a short exponential backoff.